Seven days is the threshold for expiration warnings on API keys created in the Claude Console. When a key's lifetime is shorter than 7 days, it reaches its end date without any warning email being sent. Otherwise, the person who created the key is the one notified, through an email from Anthropic as the expiration date draws near.